Lucía is a DevOps engineer whose company reaches Claude through Claude Platform on AWS. She needs to remove an outdated Skill, but the snippet a colleague sent her uses an Anthropic API key, and her shell holds AWS credentials instead.

On Claude Platform on AWS, the Delete Skill request goes to a regional host and is signed with SigV4, using curl's `--aws-sigv4` option:

```bash
curl https://aws-external-anthropic.$AWS_REGION.api.aws/v1/skills/$SKILL_ID \
    -X DELETE \
    -H 'anthropic-version: 2026-10-21' \
    --aws-sigv4 "aws:amz:$AWS_REGION:aws-external-anthropic" \
    --user "$AWS_ACCESS_KEY_ID:$AWS_SECRET_ACCESS_KEY" \
    -H "x-amz-security-token: $AWS_SESSION_TOKEN" \
    -H "anthropic-workspace-id: $ANTHROPIC_AWS_WORKSPACE_ID"
```

The region appears twice, in the hostname and in the signing string. The access key ID and secret key go in `--user`, the session token goes in `x-amz-security-token`, and the workspace is named in the `anthropic-workspace-id` header.